"Colours use default thresholds (75% / 60%), not confirmed for this plant." appears once in a floor map's legend when the plant profile's `OEE thresholds` line is absent or only a placeholder, and it disappears only when the plant has confirmed values. That line has the form "good at or above X%, poor below Y%". Whether the cutoffs are defaults or the plant's own, the legend shows them. Changing them requires the profile's two-turn approval through `onboarding`, because a report run cannot edit the profile. This describes the `daily-production-report` floor schematic in Claude for Manufacturing.